**Since my parent-organization key reads every child's Access Transparency log, I assumed there's one combined log for the whole company. Is that right?**

That assumption is wrong. Anthropic's Access Transparency transparency log (beta, read through the Compliance API) exists once per organization. Every child organization has its own log, its own origin and its own saved checkpoint, even when one parent-organization key reads all of them.

The origin is the fixed string that identifies a log, in the form `axt.anthropic.com/<your organization UUID>`, and it never changes for the life of the organization. A checkpoint is the signed statement that commits to all of a log's entries so far. A checkpoint you saved for one child therefore describes that child's log only.